The tool description for `memory`, the Claude API tool that stores files under `/memories` across conversations, includes an instruction to keep that directory organized. Your prompt doesn't need to repeat it. Reinforcement is an option for cases where Claude still creates cluttered memory files, and this wording can be added to the prompt:

```text
Note: when editing your memory folder, always try to keep its content up-to-date, coherent and organized. You can rename or delete files that are no longer relevant. Do not create new files unless necessary.
```